A cleanup routine written in Go can archive a Claude Managed Agents agent given only the stored agent ID. No fields need to be filled in: the parameters are the empty struct `anthropic.BetaAgentArchiveParams{}`, passed after the context and the ID. In the snippet, `agentID` holds the ID saved when the agent was created. The Go SDK method that performs the operation, found in the beta namespace, is `client.Beta.Agents.Archive`.

```go
if _, err := client.Beta.Agents.Archive(ctx, agentID, anthropic.BetaAgentArchiveParams{}); err != nil {
    panic(err)
}
```